**`claude agents` exiting with no supervisor (Claude Code v2.1.295)**

`claude agents`, which opens Claude Code's research-preview agent view, changed its exit behavior on macOS and Linux in v2.1.295. The change concerns the supervisor, which restarts background sessions' processes. When `claude agents` exited with no supervisor running, it no longer started a new one on its own, as earlier versions had. Running background sessions then stop about a minute later unless you run the command again, and agent view can print a notice about this as it exits.

```bash
claude agents
```